**Parameter Strategy in the scientific-problem-selection skill is only for planning new projects, isn't it?**

No, it appears in troubleshooting too. The scientific-problem-selection skill, from the bio-research plugin in Anthropic's anthropics/knowledge-work-plugins repository, lists four numbered modules for its "Troubleshoot a Problem" workflow, and Skill 4, Parameter Strategy, is one of them. There its job is to fix one parameter at a time and let the others float. The other three are Skill 5, Decision Tree Navigation, for planning decision points and moving between execution and strategic thinking; Skill 6, Adversity Response, for framing problems as opportunities for growth; and Skill 7, Problem Inversion, which supplies strategies for navigating around obstacles.